Risk detection, which reviews agents in self-hosted Claude Managed Agents, provides three details for a session under a reported risk: the finding, the evidence, and a recommended fix. Getting to them takes two selections on the **Risk detection** page of the console. Select a risk first, and then select a session.